**Q: Why did Runway build a separate ads product, and is it a different agent from Runway Agent?**

Runway Ads is the same agent, connected to a brand's Meta, Google, TikTok and LinkedIn accounts. Anthropic's case study gives several reasons for building it. Ads became one of Runway Agent's biggest uses faster than Runway expected, and they wear out quickly, so brands need more new ones to test than most teams can produce. Performance data also lived in ad tools while the creative was made elsewhere, so useful insights rarely reached the people making the next ad. Runway Ads entered beta in September and became generally available in October.